An AWS role that served a sailing school's lesson-planning agent well is about to fall short. The developer is switching how the school's self-hosted Claude Managed Agents server reaches Amazon Bedrock, and the role grants only `bedrock:InvokeModel` and `bedrock:InvokeModelWithResponseStream`.

Those two permissions match the default value of `inference.api` (`CMA_INFERENCE__API`), which is `invoke_model`. This setting applies to the `bedrock` provider only and selects the Amazon Bedrock API that carries model calls. Its other value, `messages`, is the Claude in Amazon Bedrock (`bedrock-mantle`) endpoint, and it calls for a different permission on the server's role:

| `inference.api` | Permission on the server's AWS role |
| --- | --- |
| `invoke_model` | `bedrock:InvokeModel` and `bedrock:InvokeModelWithResponseStream` |
| `messages` | `bedrock-mantle:CreateInference` |

With `messages`, `bedrock-mantle:CreateInference` takes the place of the other two. The developer grants it to the role, sets `inference.api` to `messages`, and restarts the server.